**Q: Designing an onboarding bot for our Claude Console organization. It has to invite people. Key or token?**

Give it a token with the `org:admin` scope. Inviting members is a sensitive action, and by default only such a token can perform sensitive actions in a Claude Console organization.

This catches people out because a Console Admin API key can call the Admin API, which is the API that manages members and invites. Access to that API doesn't lift the default restriction on sensitive actions, so don't build the invite step around a key.

The token is short-lived and acts as a person or a service account. For an automated job like your bot, it fits when the platform the bot runs on has an identity provider.